Where should someone new to prompt caching on the Claude API begin? The recommended first step lets the API pick the block: it finds the last cacheable block in the request and caches it. A TypeScript developer asks for this by putting `cache_control` at the top level of the `client.messages.create` parameters, at the same depth as `model`. This mode is called automatic caching.

```typescript
const response = await client.messages.create({
  model: "claude-opus-5-6",
  max_tokens: 16000,
  cache_control: { type: "ephemeral" }, // auto-caches the last cacheable block
  system: "You review code against this long style guide...",
  messages: [{ role: "user", content: "Which rules cover naming?" }],
});
```